Copying a delete command straight from a runbook would miss something at a car rental company, where the engineer replaced a token months before Claude's link to the reservations server was breached.

On a Helm install of a compromised MCP tunnel in Claude Enterprise, Secret names can differ from the usual ones, since a name changes when you replace a connect token or your own certificate authority (CA). The engineer lists them first:

```bash
kubectl -n mcp-tunnel get secrets
```

The list reveals the `mcp-tunnel` Secret and each Secret created for a token, a CA or a certificate. The engineer edits this command to name every one of them:

```bash
kubectl -n mcp-tunnel delete secret mcp-tunnel tunnel-connect
```

An install with another install name uses that name in place of `mcp-tunnel`.